**Retrieval-augmented generation with Claude and Pinecone: an overview**

Retrieval-augmented generation (RAG) is a technique in which relevant records are first fetched from a data store and then given to Claude so that its answer draws on them. The Claude Cookbook includes a Python notebook on this pattern, "Retrieval-augmented generation using Pinecone", written by Alex Albert and published on February 18, 2024. It connects Claude to data held in a Pinecone vector database and relies on semantic search, meaning search by similarity of meaning.

The work proceeds in four stages:

1. A dataset is embedded with Voyage AI's embedding model, which turns each text into a vector of numbers.
2. Those vectors are uploaded to a Pinecone index.
3. Information is retrieved from the vector database.
4. Claude answers questions using what was retrieved.

Stage three links the stored data to the answer. Once the index is populated, a natural language question is itself embedded and queried against the index, and Pinecone returns the product descriptions that are semantically similar to it. The notebook's sample question is "I want to get my daughter more interested in science. What kind of gifts should I get her?"

Three services take part, so the setup needs three credentials: a Claude API key, a free Pinecone API key and a free Voyage AI API key. One install line covers the libraries.

```python
%pip install anthropic datasets pinecone-client voyageai

ANTHROPIC_API_KEY = "<YOUR_ANTHROPIC_API_KEY>"
PINECONE_API_KEY = "<YOUR_PINECONE_API_KEY>"
VOYAGE_API_KEY = "<YOUR_VOYAGE_API_KEY>"
```